**Where the credential goes on the direct API**

Mei, a site reliability engineer, has been handed a credential and asked to pull one flagged message from `https://api.anthropic.com`. She knows the URL but isn't sure which header should carry the secret.

For Get Review Item, the beta Compliance API endpoint that returns a message Anthropic flagged for her organization to review, the direct Anthropic API call passes the credential as a bearer token in the `Authorization` header:

```bash
curl https://api.anthropic.com/v1/compliance/review/items/$ITEM_ID \
    -H 'anthropic-version: 2026-10-21' \
    -H "Authorization: Bearer $ANTHROPIC_API_KEY"
```

The credential must also be the right kind. In a Claude Console organization, it is an OAuth token with the `flagged_messages:read` scope, whose user or service account has the Admin role. A Compliance Access Key needs `read:compliance_review_items`; keys of a parent organization, or of one under it, can use `read:compliance_user_data` or `read:org_audit` instead.